A command-line tool for publishing podcast episodes has two exit problems. It hangs because a forgotten yes/no prompt is still open, and after the developer's quick fix it quits halfway through an upload.

The tool drives a Claude Managed Agents session with async tools, in which the client answers calls on background threads so that the loop keeps reading events. The two kinds of thread should be started differently in Python. Approval threads get `daemon=True`, so an unanswered approval doesn't hold up the exit. Threads that run custom tools, such as the upload that her code performs, stay non-daemon, so a running tool finishes before the program ends.

```python
# asks a person, then sends user.tool_confirmation
threading.Thread(target=confirm, args=(event,), daemon=True).start()

# executes the tool, then sends user.custom_tool_result
threading.Thread(target=run, args=(event,)).start()
```

`confirm` and `run` are her own functions, and `event` is the tool-use event from the session stream.